**Q: MCP transports, local vs. remote: what's used for each?**

The Model Context Protocol (MCP), the open standard for how LLMs communicate with external systems, uses different transports depending on where the MCP server runs. Anthropic's October 31, 2025 article on MCP describes them as follows:

- **Local servers** use Stdio transport, which provides minimal overhead.
- **Remote servers** use Server-sent events (SSE) and Streamable HTTP, which maintain persistent connections.

An MCP server is the side of the connection that makes an application's tools and data available, while AI agents and chatbots like Claude connect through an MCP Client. Anthropic cites these three transports when it says that MCP uses efficient protocols.